**`nominated_via_organization_uuid`**

On the `parent_organization_centralized_management_setup_updated` activity in the Claude Compliance API feed (`GET /v1/compliance/activities`), `nominated_via_organization_uuid` holds the UUID of the organization through which an administrator was proposed. It relates to the action `nominee_added`, which records an addition to the proposed administrators of a Centralized Management setup. Use it instead of `nominated_via_organization_id`, which is deprecated. Events recorded before the UUID field existed do not have it set.